**The files are there and the skills are missing**

A brewery's upload of its batch-recipe plugin ended in an error, yet the version list shows that it was stored. Staff report that the plugin's skills do not work in claude.ai.

In the Plugins API on Claude Platform, a failed upload can store files without finishing registration, the step that makes a version's skills usable by members. No field shows whether registration completed. Follow the procedure for `registration_pending`, after first ruling out the version's content scan and the plugin's installation settings.

* **Not pinned:** upload the same files again as a version. This reruns the registration and stores one more identical version, normally served at once, so members can lose the plugin because of content scanning.
* **Pinned** (fixed to a chosen served version): upload a new version, then set `served_version_id` to it. Neither an upload alone nor setting the version already served registers anything.